REVIEW.md, the review instructions in the GitHub repository anthropics/terraform-provider-anthropic, sets out under the heading "What to write" the three things every breaking-change finding must name. The reviewer states the resource type and attribute path, the class of break, and what an existing user sees in Terraform's terms. A breaking change there means anything that makes existing configurations, recorded state or the effect of an apply work worse with a provider built from the pull request's head than with one built from the base branch.